**Q: We put our developers behind the Claude Code Gateway with per-user spend limits. When someone gets a 429, how do we tell that it was their spend limit?**

Check the error code inside the response. Claude Code 2.1.333 added a field to the Gateway's 429 response for a user who has reached their spend limit:

```
error.details.error_code: spend_limit_reached
```

The path runs from `error` to `details` to `error_code`, and the value is `spend_limit_reached`. The HTTP status for this case is 429, and the added field identifies the cause as the user's reached spend limit. Tooling that handles Gateway errors can read `error.details.error_code` to recognize this case.